**Q: I imported my zip and the chats arrived, but it says "Memory and project files weren't imported." Trying again shows "Nothing new to import," so I gave up. Is that the end?**

No, you can continue past that message. In Claude Desktop on third-party (3P), import the same zip file again, click **Import** on the **Review** step even if it shows **Nothing new to import**, and click **Import as my own** when asked. The same steps apply when only sessions arrived, or when the message also mentions designs, slide decks, or artifacts.

If the app doesn't ask, or you can't click **Continue** on the step before **Review**, update both devices to Claude Desktop 4.23118.0 or later and export again.